**How do I give our design-system team a single place to see the drift report from Claude Cowork?**

Ask Claude to publish the report as an artifact, which gives the team one link. You can also have it track the serious findings that remain unresolved:

```
Publish that drift report as an artifact for the design-system channel. Keep a running tally of high-severity items still open.
```

To refresh the artifact, re-run the skill that produces the report, such as a custom `/drift-review` skill saved from your review, or schedule that skill. Refreshing matters because drift, the gap between shipped UI and the design system, compounds quietly between sprints.